**We activated an S3 bucket for EFS, never attached it, and now want to unregister it. What's the Python call, and will it take long?**

Delete its External Storage. In Enterprise Frontier Safeguards (EFS, in beta), the External Storage, with an ID starting `estrg_`, is Anthropic's record of your bucket; the S3 bucket itself is a separate thing. With the Python SDK and the Admin API:

```python
import anthropic

client = anthropic.Anthropic()

deleted = client.beta.organization.external_storage.delete(
    "estrg_01SDCCSbTxrXDpWc1phhtcfK"
)

print(f"id: {deleted.id}")
```

When the bucket's status is `pending_configuration` or `available`, Anthropic deletes the record at once. The delete is refused, though, while your organization's policy lists the bucket, so take it out of the policy first.